On an event-ticketing site, the server sends Claude login parameters ahead of the browser redirect, yet the code reports failure every time. The developer's wrapper treats only status 200 as success.

For Sign in with Claude (beta), this call is a pushed authorization request to `https://auth.claude.com/v1/oauth/par`, and a successful one returns HTTP 201. The body looks like this:

```json
{
  "request_uri": "urn:ietf:params:oauth:request_uri:EXAMPLE",
  "expires_in": 600
}
```

The wrapper should accept 201 and read `request_uri`, the short-lived reference that the browser carries along with the client ID in place of the full set of values. It is valid for 600 seconds, as `expires_in` shows. A value created when the server starts would therefore expire, so the ticketing site makes the request on each click of the sign-in button.